Picture a token endpoint outage that begins shortly before a federated Claude API token is due for renewal and continues. Under Workload Identity Federation, the Anthropic SDK tolerates the unreachable endpoint at 120 seconds before expiry by reusing its cached token. At 30 seconds before expiry that tolerance ends: the cached token is too close to expiring to be safe, so a failed token exchange produces an error. The 30-second point is the SDK's mandatory refresh.